Recognizing that Claude's output needed checking was not the main difficulty for the Claude Academy participants Anthropic studied. Carrying out the check in a field they did not know well was harder. Interviews named lack of domain expertise, rather than time pressure, as the biggest barrier, and self-rated confidence pointed the same way, peaking for knowing when to verify and dropping for judging correctness and completeness. Anthropic noted this agreement, without claims about AI users broadly, in its September 2026 Education Report "How people check Claude's work".